A beekeeping app's per-session image runs as a non-root user, and sessions with saved hive records stall while the log says `cannot create the memory store's folder`. The developer's first idea is to share a host folder into every container.

No shared folder is required. In Claude Managed Agents (beta) self-hosted sandboxes, the SDK's `EnvironmentWorker` downloads each memory store (persistent files that Anthropic holds) to a path under `/mnt/memory/`, so the image needs that directory to be writable by the worker's user:

```bash
mkdir -p /mnt/memory && chown <worker-user> /mnt/memory
```

Bind-mounting the memory directories to the host adds nothing, because the worker uploads changes before the sandbox exits and a discarded sandbox leaves nothing to clean up. Leave the per-store subdirectories out of the image: the worker creates them and refuses the work item if something already exists at that path.